Thinking that appears at the start of a turn and never again after tool results is the default for extended thinking (`budget_tokens`) on the Claude API: there is one round of thinking per turn. To get more thinking once tool results come back, send the `interleaved-thinking-2025-05-14` beta. This fix applies on the models where interleaving works, a group that excludes Claude Opus 4.6 because that model disregards the beta.